**`ip_allowlist_duplicate_range`**

`ip_allowlist_duplicate_range` is an HTTP status 400 error in the Claude API's beta IP Allowlist, which manages an organization's list of IP ranges. It means that two elements of `ip_ranges` are the same network. Its details object has this shape:

```
BetaIPAllowlistDuplicateRangeErrorDetails
  error_code: "ip_allowlist_duplicate_range"
  ip_range: string
```

The `ip_range` string holds the network, normalized.